Nineteen tools prefixed `people_` and five prefixed `groups_` add up to a total of 24. That count describes the tool list of a Claude marketplace entry that lets users interact with ministry data in conversation. The larger family includes `people_forms` and `people_notes`, and the smaller one includes `groups_memberships`. The entry with this list is Planning Center.